**Q: All I've got is a pretty rough copy of our shop drawing. If claude-for-manufacturing rates its read of it as poor, I'm guessing the layout won't get saved at all. Correct?**

Correct. The floor layout contract in Anthropic's claude-for-manufacturing plugin has a required header line called `Read`, which grades how the floor plan drawing was read. It takes one of three values: `clean`, `partial` or `poor`. A `poor` read is never saved to the plant profile. Keep this header line apart from the `Read` column in the machine table, which marks each individual label as `clear` or `unsure`. The contract's worked example shows the header as:

```
- **Read:** clean
```